The PromQL query `rate(claude_code_token_usage_tokens_total[5m])` shows the rate at which Claude Code consumes tokens over time. It has one condition: it requires multiple data points to work. Kashyap Coimbatore Murali's Claude Code ROI guide includes it among its key Prometheus queries, with this sample output by token type:

```promql
rate(claude_code_token_usage_tokens_total[5m])
{type="input"} 2.5
{type="output"} 6.2
{type="cacheRead"} 261.5
```